# Troubleshooting: `Concurrent subagent limit reached` in Claude Code

**Symptom.** Claude is delegating work to subagents in a Claude Code session and the message `Concurrent subagent limit reached` appears.

**Cause.** Claude Code caps the number of subagents Claude can have running at the same moment in one session. From v2.1.349, the default follows your machine's memory:

| Memory | Default cap |
| --- | --- |
| More than 4 GB | 64 subagents |
| 4 GB or less | 32 subagents |

**Fix.** The condition clears by itself: once running subagents finish, Claude can start new ones. For a different cap, assign a positive whole number to the `CLAUDE_CODE_MAX_CONCURRENT_SUBAGENTS` environment variable.

**If the numbers don't add up.** Several kinds of run follow their own rules.

- Forks started with `/subtask` and resumed subagents use up slots, yet the cap never stops them from running.
- Ultracode sessions are exempt.
- Workflow agents and agent team teammates are left out of the count.

A session with several resumed subagents running therefore has fewer slots left for new ones, while teammates in an agent team take none.

**Don't confuse it with the depth setting.** A separate variable, `CLAUDE_CODE_MAX_SUBAGENT_SPAWN_DEPTH`, decides how many layers of subagents may exist below the main conversation, not how many run together. Setting it to `"2"` under `env` in `settings.json` lets subagents delegate to one more layer, which can't delegate onward with the `Agent` tool. Setting it to `1` ends subagent delegation through that tool.